Prefetch testing needs more than one timing. Prefetching puts the results of predictable tool calls into the first user turn of a Claude API agent's task, before any model call. Measure the typical wait and also the slow tail, meaning the slowest runs. A third number matters when someone is watching for a response: time to first visible output, because with the results already supplied the first call may think before it outputs anything.